`migrate` is a one-time container in the Docker Compose stack of self-hosted Claude Managed Agents. Its job is to create the database tables, and the server starts only after it has exited with status `0`. For that reason, its log is the place to look when the server never comes up:

```bash
docker compose logs migrate
```